**Q: I'm setting up Claude Tag to look after a project long term. What should I hook it up to, and how do I tell whether it can really see those things?**

A: Connect whatever Claude needs to read for the job: the tracker, the channels where the work happens, and the docs where decisions land. In Claude Tag, connections are what show Claude the tools your team uses and the information at hand. After connecting them, confirm the access by asking Claude in the channel where the work lives:

```
what can you access from here?
```

Compare the answer with your list before you post the message that hands over the job.